A startup founder in Dublin has a draft brief and no lawyer to review it. She does not know where to begin looking for one.

The brief-section-drafter skill in the litigation-legal plugin of Anthropic's claude-for-legal repository includes a pointer for non-lawyers in this position, shown as part of its warning before filing. For anyone who needs a licensed attorney, solicitor, barrister or other authorised legal professional, it calls the professional regulator's referral service the fastest starting point. It lists the state bar in the US, the SRA or Bar Standards Board in England & Wales, and the Law Society in Scotland, Northern Ireland, Ireland, Canada or Australia. Elsewhere, it points to the jurisdiction's equivalent.

For the founder, that means the Law Society in Ireland. The skill has Claude withhold filing-ready status until she confirms that an attorney has reviewed the draft.